**If my company gets approved to offer Enterprise Frontier Safeguards, can we turn it on for everyone who buys from us?**

Approval covers only your side. Under the Claude Platform announcement of December 17, 2026, approved companies could offer Enterprise Frontier Safeguards (EFS) to their own eligible customers. Two separate conditions applied: the company offering EFS had to be approved, and each customer receiving it had to be eligible.

Offering EFS was in beta at that date. Before promising it to a customer, confirm that the customer is eligible, and check the list of platforms where EFS is available.